An open-source charting library lives in a GitHub organization with many public repositories. To save setup time, a maintainer plans one catch-all pattern so that any of them can call the Claude API from GitHub Actions. In Workload Identity Federation (WIF), a federation rule determines which workflow runs can exchange a GitHub token for an Anthropic token, and the catch-all is a `subject_prefix` of `repo:your-org/*`.

Used alone, that prefix matches every repository in the organization. Without a `ref` constraint it also matches `pull_request` runs triggered from forks, so anyone who can open a pull request against a matching repository could obtain a federated Anthropic token. The rule's `match` block should be locked to the narrowest scope that fits, such as one repository's main branch:

```json
"match": {
  "subject_prefix": "repo:your-org/your-repo:ref:refs/heads/main",
  "audience": "https://api.anthropic.com",
  "claims": { "repository_owner": "your-org" }
}
```